**File upload in the Claude chat bar**

The (+) button in the Claude app's chat bar opens a way to browse files and upload them to a conversation. Dragging and dropping files into the chat box area does the same job. In a user feedback analysis, uploads cover supplementary material that sits outside the tools linked to Claude through connectors: NPS (Net Promoter Score) responses in CSV form, interview transcripts as PDFs, feedback forms and user research notes.